Code that looks for a `wrkspc_` ID in a Safety Case message copy will not find one in the workspace field. In Enterprise Frontier Safeguards (beta), the copy identifies the sending workspace by UUID in `workspace_uuid`, or gives `null` if no workspace was named. Beside it sit `organization_uuid`, the message `id`, `request_time`, `source`, and `schema_version`. The exchange itself appears as `request` and `response` in Messages API format, with your `metadata` and its `user_id` inside `request`. A parser must accept a `null` `response`. The file with this layout is the Transcript.